A token that doesn't list Anthropic among its audiences is corrected at the point where it is requested. For an Idira Secure Workload Access workload using Workload Identity Federation with the Claude API, ask for the JWT-SVID (SPIFFE identity token) with `https://api.anthropic.com` as the audience. Omitting `audience` from the federation rule won't get around this, because the rule checks for that URL anyway. To find out whether this problem applies, decode the token where the workload runs and read its `aud` claim.